The Web Search Tool from AWS reaches agents as an MCP tool in Claude Managed Agents on Amazon Bedrock (beta). It is delivered by Amazon Bedrock AgentCore Gateway, the service that gives agents their MCP tools. Two controls govern access to a gateway's tools: the IAM role that the session runs as, and the gateway's own authorization. AWS describes the tool on its "Add tools and skills" page.